**Am I right that in Claude for Legal the agents are the background workflows and the connectors are what link Claude to our systems?**

Yes. Agents live in `<plugin>/agents/` and are scheduled or event-driven workflows, such as the renewal watcher, the docket watcher and the reg-change monitor. They run in the background and either post to a channel or write a file.

Connectors are MCP servers, configured per plugin in `.mcp.json`. They wire Claude to your data in CLM, DMS, e-discovery, research and productivity systems.